Priya runs a two-person bookkeeping software company and is about to let an AI tool question her about the agent she wants built. Before spending the time, she wants to know how her answers become something she can actually run.

The tool is launch-your-agent, a Claude Code skill in the GitHub repository anthropics/launch-your-agent, and it includes a reference file on exactly this point:

```
.claude/skills/launch-your-agent/references/interview.md
```

That file describes how the skill turns a short, iterative interview with a technical founder into a concrete, launchable configuration for Claude Managed Agents (CMA). It is a companion to `cma-primitives.md`, the inventory of what can be configured. Priya can read `cma-primitives.md` to see which building blocks exist, then `interview.md` to see how interview answers select among them. The repository is a reference implementation that is not maintained and does not accept contributions.